**`tool_reference`: offering a pre-declared tool by name (beta)**

A `tool_reference` points to a tool that the first Claude API request already listed with `defer_loading: true`, the setting that hides it from Claude until it is referred to. Placed in a `tool_addition` block of a system message, it offers that tool:

```json
{
  "role": "system",
  "content": [
    {
      "type": "tool_addition",
      "tool": { "type": "tool_reference", "name": "search_tickets" }
    }
  ]
}
```

Naming a tool in a `tool_removal` block withdraws it. Send the beta header `inline-tools-2026-09-15` or `mid-conversation-tool-changes-2026-07-01`, and keep at least one declared tool undeferred.